**Q: Need the exact curl to pause an agent. Self-hosted Claude Managed Agents.**

Send a POST to `/v1/agents/{agent_id}/pause` on your server, from a terminal that points at it:

```bash
curl "$ANTHROPIC_BASE_URL/v1/agents/agent_local_011CYm1BLqPXpQRk5khsSXrs/pause" \
  -sS \
  --fail-with-body \
  -X POST \
  -H "x-api-key: $ANTHROPIC_API_KEY" \
  -H "anthropic-version: 2026-10-21" \
  -H "anthropic-beta: managed-agents-2026-04-01"
```

Swap in your own agent's ID for `agent_local_011CYm1BLqPXpQRk5khsSXrs`. The `x-api-key` header holds the server API key. If you authenticate with a single sign-on token, replace that header with `Authorization: Bearer $ANTHROPIC_AUTH_TOKEN`. The request includes the beta header `managed-agents-2026-04-01` and the version `2026-10-21`.

The response is the agent with a `status` object. Before you send it, know that a pause ends the sandboxes of the agent's sessions, idle ones included.